**Q: Can you show me what a monthly spend cap for one person looks like in Terraform with Anthropic's provider?**

The documentation for the `anthropic_beta_spend_limit` resource gives this example:

```terraform
resource "anthropic_beta_spend_limit" "example_beta_spend_limit" {
  amount = "50000"
  scope  = { user = { user_id = "user_01WxYzAbCdEfGhJkMnPqRsTu" } }
  period = "monthly"
}
```

It caps one member's metered spend at $500.00 per month when billing is in USD, since `amount` is given in cents. The `scope` argument holds a `user` object whose `user_id` names the member; the ID shown is a sample, so you would put in the tagged ID of a real member. Setting `period` to "monthly" makes the cap reset each month. Per-user limits like this one are what Claude Enterprise organizations set.